**No "Request tier increase" button on Claude Platform on AWS?**

*A colleague told me to click "Request tier increase", but we use Claude Platform on AWS. What should I look for, and what permissions do I need?*

On Claude Platform on AWS, the button on the Claude Console's **Rate limits** page is labeled **Request higher limits**. It is the one to use for both rate limits and the spend cap.

Using it takes permissions in two places. In the Claude Console you need the Admin role. You also need these two IAM actions:

```
ListAccountRateLimitIncreaseRequests
CreateAccountRateLimitIncreaseRequest
```

The Admin role alone doesn't meet the requirement, and neither do the IAM actions alone, so check that you have the role and both actions before you try to submit a request.